`claude_code_self_hosted_runner_locked_account{email}` is a Prometheus series of the Claude Code self-hosted runner, which executes cloud sessions on your hosts (public beta on Team and Enterprise plans). It shows up once the runner has locked to a user and a session token with an `act.email` claim has been issued. A runner locked to a Claude Tag agent doesn't report it, since those session tokens carry no `act.email`. The label holds the account email, so drop or hash it at scrape time, for example with Prometheus `metric_relabel_configs`, if your metrics store is broadly readable.